**Can I structure my Skill's description with XML tags and paste in a full page of detail?**

*I use tags all over my prompts for Claude and figured they'd tidy up the `description` too. My draft is about 1,500 characters.*

Both ideas break the rules for that field. In the YAML frontmatter of an Agent Skill's `SKILL.md`, the `description` cannot contain XML tags and has a maximum of 1,024 characters, so your draft needs the tags removed and roughly 500 characters cut. It also must be non-empty, so leaving it blank is not a way out.

While trimming, protect two things: what the Skill does and when to use it. The description should cover both, for example: "Extracts text from PDF files. Use when the user needs the text of a PDF."